**Is it safe to treat everything rated `descriptive` in Compliance API Security posture results as "just informational"?**

Only one of the three statuses behind that rating means that. All three appear as Descriptive on the Security posture page, so check `status` to tell them apart:

- `descriptive` marks an information-only control, which is reported and not rated.
- `not_applicable` means the control does not apply to the organization.
- `not_evaluated` means a setting could not be read: either the control's own setting, or another one that decides whether the control applies.

The last two can occur on any kind of control. A `not_evaluated` entry reports a failed read, so it tells you neither that the control passed nor that it is irrelevant.